**Getting the pane on a narrow terminal**

On a terminal under 144 columns wide, the early-access live pane of Claude Code's code-modernization plugin does not open automatically, but it can still be brought up. In its place, and also after the pane has been hidden, a single row sits above the prompt with a summary of where the workspace stands. The control in that row that places the pane on screen regardless of width is the **show pane** button.